Before a batch of graphics gets made, a cautious auto-repair shop owner wants to know how big the job is and whether he gets a say. The worked example for the social-content-engine skill, in Anthropic's small-business plugin, has Claude show a generation budget and ask to proceed before it creates any Canva designs. The budget lists Canva rows (calendar entries that need a design), candidates per row (the options made for each post), total designs and approximate API calls. For the sample company's July batch it reads:

```
Generation budget for this batch:
  Canva rows:          6
  Candidates per row:  3
  Total designs:       18
  API calls (approx):  ~90
```

Three candidates per row is the default. Once the sample owner, Ray Okonkwo, says yes at that default, the number is locked at 3 for the session.